**Q: Isn't an MCP Server Card pointless if it doesn't list the server's tools? I assumed they'd hold the feature until that was figured out.**

The authors of SEP-2127 (created 2026-01-21), the proposal for MCP Server Cards, deliberately chose not to wait. A Server Card is a static metadata document describing a remote Model Context Protocol server, and it leaves out primitives, meaning tools, resources and prompts.

Their reasoning was that discovery is valuable by itself. Knowing that a server exists, where to connect, and which transports and protocol versions it supports is what an end user or IDE needs to install and configure it. A registry needs the same information to index the server. None of those jobs depends on knowing the tool list in advance.